**Changing one service account by its ID in the Claude API**

To modify a service account (a named non-human identity in your organization), place its ID at the end of the service accounts path and send a POST request. For an account whose ID is `svac_01SDCCSbTxrXDpWc1phhtcfK`, the request line is:

```
POST /v1/organizations/service_accounts/svac_01SDCCSbTxrXDpWc1phhtcfK
```

That last segment fills the string path parameter `service_account_id`. The operation is the Claude API's beta Update Service Account endpoint, which is authorized with an `org:admin` OAuth access token and rejects Admin API keys.